Construction bid packets vary from a few pages to thick binders, and a contractor's estimating tool wants the longest write-up Claude can give for each. The developer had planned to measure every packet first and subtract its size from the model's capacity.

The Claude Messages API makes that step unnecessary. A request can ask for a large output without any calculation of input size, then check `stop_reason`, the field that says why generation ended. When the value is `model_context_window_exceeded`, the response filled the model's context window, so Claude generated the most tokens there was room for given that input.

```python
if response.stop_reason == "model_context_window_exceeded":
    print(f"Generated {response.usage.output_tokens} tokens (context limit reached)")
```

The Python code should treat such a response as truncated, for instance by adding a notice. Requests that enable Resumable Messages (beta) follow that feature's own steps for this stop reason.